**Q: How does paging work when listing projects in the Compliance API? The token looks like base64, so can I decode it and build my own cursor?**

Don't decode it. The token from `GET /v1/compliance/apps/projects` (List projects) is opaque: it should not be parsed or interpreted, because its format may change without notice.

Each response has three top-level fields. `data` is the array of projects, `has_more` says whether more records exist beyond the current result set, and `next_page` is a string token or null. To fetch the following page, pass the `next_page` value unchanged as the `page` query parameter:

```bash
curl "https://api.anthropic.com/v1/compliance/apps/projects?page=$NEXT_PAGE" \
    -H 'anthropic-version: 2026-10-21' \
    -H "Authorization: Bearer $ANTHROPIC_COMPLIANCE_API_KEY"
```

Here `$NEXT_PAGE` holds the previous response's `next_page`. Continue while `has_more` is true.